**`validate_archive` and `validate_repository`**

`validate_archive(**params)` and `validate_repository(**params)` are the two beta methods on `client.beta.organization.plugin_marketplaces` that validate a plugin marketplace in the Anthropic Python SDK. The first calls POST /v1/organizations/plugin_marketplaces/validate_archive, and the second calls POST /v1/organizations/plugin_marketplaces/validate_repository. Each returns a `BetaPluginMarketplaceValidationReport`, and neither path contains a marketplace ID.

```python
# client is an SDK client; the dicts hold request parameters
marketplaces = client.beta.organization.plugin_marketplaces
archive_report = marketplaces.validate_archive(**archive_params)
repository_report = marketplaces.validate_repository(**repository_params)
```